**Q: I'd like a lint rule that flags anything a Claude batch request isn't allowed to contain. What belongs on the deny list?**

The list for the Message Batches API is short. A batch request can't set any of these:

- `stream`
- `speed`
- `fallbacks`
- `max_tokens: 0`

It also can't use async tools, meaning the wait tool or a `status` on a `tool_result`.

Keep the rule narrow. Most Messages API features carry over to batches, including vision, tools and caching, so your linter shouldn't reject a request for holding images, tool definitions or `cache_control`. For `max_tokens`, check the value and not the mere presence of the field: zero is the excluded value, while a setting such as `max_tokens=16000` is ordinary in a batch request.